# How to Review Agent Work in a Thread, Using Firecrawl's Cases

Claude Tag, Anthropic's agent for team channels, posts its work into the Slack thread where it was tagged. Two incidents at the startup Firecrawl, reported in Anthropic's case study, show what a reviewer can look for there. Firecrawl used Claude Opus 5 and later Claude Opus 5.5 for Claude Tag, and neither incident is attributed to a specific version.

**1. Read what was left unverified.** During a September 15 layout fix, the live page sat behind a login. Claude said in its report that it had checked the layout on an isolated copy. Eric Ciarla, Firecrawl's cofounder and Chief Growth Officer, thus knew what was still unconfirmed before he reviewed and merged the pull request.

**2. Note the alternatives named with a first diagnosis.** In Firecrawl's agent product, a follow-up question was displaying the results table from the previous answer. Claude's first suspect was the way the frontend polled for results, though it flagged the server as a possibility.

**3. Check whether the fix removed the bug.** Claude tested its own frontend fix and the bug was still present. It kept looking and located the real cause in the agent's backend sandbox, which saved files one folder too deep.

**4. Ship the change that passed and close the other.** The nine-line fix passed all four production QA checks. Firecrawl's team closed the frontend pull request, which wouldn't have worked.

**5. Leave the context for the next person.** Ciarla said that a teammate can begin an investigation in Slack and keep the working context visible so that someone else can steer it, which lets the AI session become part of a team handoff. The case study reports that Firecrawl's support engineers now carry their own tool requests through to a merged fix within one thread.